With iterative refinement, Claude's output becomes the input to a follow-up prompt. That next prompt asks Claude to verify its previous statements or to expand on them, which can catch inconsistencies and correct them. The approach belongs to the advanced techniques for minimizing hallucinations, the factually wrong or context-contradicting text that language models sometimes produce. It reduces such errors but leaves a need to validate critical information.